**Q: Which Zoom Marketplace scopes do I need for listing apps, API call logs, deeplinks, app info, entitlements and custom fields?**

These split into two groups in the granular OAuth scopes reference of the Zoom plugin from Anthropic's knowledge-work-plugins repository. Three Marketplace App endpoints list only an `:admin` scope:

- List apps: `marketplace:read:list_apps:admin`
- Get API call logs: `marketplace:read:list_api_logs:admin`
- Generate Zoom App Deeplink: `marketplace:write:app_deeplink:admin`

The rest list both a plain scope and its `:admin` form:

- Get information about an app: `marketplace:read:app`, `marketplace:read:app:admin`
- Get app user entitlements, and Get a user's entitlements: `marketplace:read:list_user_entitlements`, `marketplace:read:list_user_entitlements:admin`
- Get user's custom field values: `marketplace:read:custom_fields`, `marketplace:read:custom_fields:admin`

Generating a deeplink is the only one here under a write scope.